**A 400 error after sending partial output back to Claude**

When code sends a truncated response back as the final message and gets a 400 from Claude Opus 5.5, Claude Sonnet 5.5, Claude Fable 5.1 or Claude Haiku 5.5, the last message's role explains it. These current models reject any Claude API request that ends with an assistant message. Moving from Claude Haiku 4.5 to Claude Haiku 5.5 triggers the error too, since the newer Haiku behaves like the other current models. The rejected technique is called assistant prefill, and it is accepted solely on the legacy Claude Haiku 4.5.